**I already approved the websites that my MCP App embeds yesterday. Today Claude is asking me again. I thought approval was a one-time thing, so is something broken?**

Nothing is broken. With a custom connector, one that a user added to Claude by URL, you should expect Claude to repeat its request to allow the origins declared in `frameDomains`. That can happen in a new conversation, for example, or when you declare an origin that the user hasn't seen listed before. Keep the list of origins short and stable.

This approval flow applies where embedded sites are available for custom connectors, which is a limited set of organizations and not every conversation. A directory connector with a Verified listing follows a different rule: a site loads only when the listing allows its origin.